**Fiscal.ai connector: which tools?**

Two. The Fiscal.ai connector on the Claude marketplace lists these tools:

```
api_docs
execute_code
```

A tool here is a named function that the connector makes available for Claude to call. The listing names `api_docs` and `execute_code` as the full set, rather than offering a separate tool for each type of data. Fiscal.ai itself is presented under the tagline "Clean Public Equity Fundamental Data", and its listing describes fundamental metrics and ratios, company-specific KPIs, revenue segments, adjusted metrics, and historical and current market quotes.